The `user.define_outcome` event, part of Claude Managed Agents (beta), is sent to a session to start an outcome: a described result that a grader evaluates against a rubric. This example points to a rubric uploaded as a file and sets five iterations:

```json
{
  "type": "user.define_outcome",
  "description": "Build a DCF model for Costco in .xlsx",
  "rubric": { "type": "file", "file_id": "file_01..." },
  "max_iterations": 5
}
```

On receipt, the event is echoed back with two additions, a `processed_at` timestamp and an `outcome_id`.